Before an interactive Claude Code slash command executes anything, it should summarize the actions for the user to confirm, and the user should have a way to cancel or restart. Such a command should also say what is coming, help the user understand the purpose, and suggest recommended options as defaults. Together these five recommendations for commands that ask questions with the AskUserQuestion tool make up the "User Experience" best practices in the command-development skill of Anthropic's plugin-dev plugin.